**What does Anthropic mean by "close your patch gap," and why is it first on the list?**

Closing the patch gap is the first recommendation in Anthropic's post "Preparing your security program for AI-accelerated offense." It concerns systems that remain unpatched after a fix for a known vulnerability exists. Anthropic says AI models are very effective at recognizing the signatures of known, already-patched vulnerabilities in systems that have not applied the fix. It also describes reversing a patch into a working exploit as exactly the kind of mechanical analysis at which these models excel. The result, in Anthropic's view, is that the window between a patch being published and an exploit becoming available is shrinking.